Suppose a conversation with Claude was already running when an admin connected Atlassian Cloud, and you now want Claude to look at an issue in that same thread. Name the service in your message, such as asking Claude to use Jira, because that is how an existing thread starts using it. Starting a new thread avoids the step, since fresh threads get the connection automatically. Both cases describe how Claude Tag's Jira & Confluence connector behaves in channels where it's on.